**Scope and default of `pluginConfigs`**

In Claude Code, `pluginConfigs` (the key that stores non-sensitive plugin configuration answers) has user or managed scope and is unset by default. It belongs in `~/.claude/settings.json` or in the settings your organization deploys. Entries in project settings (`.claude/settings.json`) and local settings (`.claude/settings.local.json`) are ignored. The reason is that Claude Code substitutes these values into plugin hook, MCP, and LSP configurations, and a cloned repository must not be able to supply them.